# What the effort level controls in Claude Code

Claude Code gives developers two separate choices that affect cost: which model to use, and what effort level to run it at. The effort level is a signal that tells the model how many resources to spend on the task in a prompt. At the lowest level, the model tries to meet the prompt's objectives with fewer tool calls, fewer tokens and less work overall. At the maximum, it is told that it can and should use as many resources as it needs.

These two choices do different jobs. Picking a model fixes the level of capability available. Setting effort decides how hard that model works, and it adds nothing to what the model knows. Effort is a dial for cost and token usage whichever model is selected, and a mismatch with the task's complexity adds cost in both directions.

An effort level that is too low tends to fail visibly. The model will likely stop early and hand back unfinished work, and the developer must then work out where it left off and prompt again. Those extra rounds can end up costing more than a correctly chosen level would have.

An effort level that is too high is harder to spot, because it may not show on every prompt or task. The model spends more tokens than necessary, takes longer to respond, and shows a pattern of overthinking or of finding more tasks than were assigned. High effort tells the model that the work is complex and difficult, and the model treats it that way.

Between these extremes sits the default. It is tuned for each model to the level where most tasks finish without overspending, which is why it is the right place to begin.